**The allow rule is in, and the files still fail**

A network engineer at a publishing house, Oksana, received a ticket saying that Claude couldn't open editors' Word manuscripts in Claude Desktop on 3P, although search, mail, calendar, and Teams were fine. She added `*.svc.ms` to the proxy's allowed hosts, which is the first fix for this symptom. The editors retried and got the same result.

The editors use the local Microsoft 365 connector, which runs on each device. When it can't read Word or PowerPoint files while those other tools work, a firewall or proxy is blocking the host that serves the PDF version of the file.

With `*.svc.ms` already allowed, Oksana's next step is to open the firewall's or proxy's log, find the host that was blocked, and allow that host.